The orchestrator pattern has a frontier Claude model plan and delegate bulk work to cheaper workers. It buys something only when there is bulk to hand off: many independent pieces, ideally too many for one context window. On work larger than any context window it cost about half as much as the frontier model solo, for a lower score. On routine search work it paid as tail insurance, at about half the average cost and less still at the expensive tail, but the result reversed on the harder full set.